**Meeting notes: obtaining the self-hosted Claude Managed Agents software**

*Topic:* The platform team wants to evaluate self-hosted Claude Managed Agents, the option in which we would host both the service (API, agent loop, and storage) and the sandboxes where tools run.

*Access.* Priya asked who grants the download. Requests for access go to our Anthropic account team. Tom pointed out that one of our Claude Console organizations might have access already. Anyone who belongs to such an organization should sign in at https://platform.claude.com and switch to that organization.

*License.* Dana wanted the terms that cover the server software. The agreement is titled "Software License Agreement: Claude Managed Agents Server," and she can read it at https://www.anthropic.com/legal/self-hosted-managed-agents-license.

*Operating instructions.* Tom asked what arrives with the software. Every release's archive has an operator guide named `operator-guide.md`, and the guide is specific to the version in that archive.

*Using Claude during the evaluation.* The team agreed to have Claude read the operator guide at the start. After that, Claude can assist in three areas: configuration of the server, running it, and writing the code that connects to it.

*Action items*

- Tom: sign in to the Claude Console and check whether an organization that he belongs to has access.
- Priya: contact the Anthropic account team if none does.
- Dana: read the license agreement.
- Platform team: once the archive is downloaded, give its `operator-guide.md` to Claude, then start a server and run a first session.